Bakers scale recipes with a PHP assistant that requests `claude-sonnet-5-6` and lists a backup model. One answer arrives from the backup, and the developer wonders whether it will vanish from history the way a declined turn does.

It stays. The assistant combines server-side fallback with message threads (beta, header `message-threads-2026-08-12`), a pairing available on the Claude API. A `fallback_message` entry in `usage.iterations` marks a response that a fallback model wrote. The SDK thread helper discards refused turns, but it keeps this one.

A thread holds one model, so the API doesn't store the fallback's turn and its `id` can't be continued. The helper therefore skips the doomed continue request. Without waiting for a 404 error, its next turn is a new create request containing the full conversation, with the same `model` and `fallbacks` that the developer set.